**How can I check that a Claude transparency log signing key I have on disk is really Anthropic's, without trusting the API that gave it to me?**

Compare it with the "Published key fingerprints" table in Anthropic's documentation. The Access Transparency log (in beta, read through the Compliance API) is committed by checkpoints, which are signed statements covering every entry so far. Anthropic lists the fingerprint of each key that signs those checkpoints in that table, outside the API, so the path that serves API responses cannot alter it. A fingerprint is the SHA-256 of the key's DER `SubjectPublicKeyInfo`. The check works for a key you saved from an earlier `GET /v1/compliance/transparency_log/keys` response and for a key that your tooling pins.